Elena, an office manager at a county court, keeps a Claude admin page open while meetings pull her away. She used to set a phone timer and click around every so often so that she wouldn't be signed out unawares and have to hunt for her place again.

Claude for Government now gives her notice. Release 2026.11.24.1 added a warning before a browser session ends in the Admin Console and account pages. When the idle timeout is near, meaning the session is about to end from inactivity, the warning includes a **Stay signed in** button. Elena clicks it and carries on. If she misses the warning and the session ends, signing in again returns her to the same page she was on, a change from the same release. She deletes the phone timer.